**Pull request description: run the inventory agent on the Python thread helper**

*Why.* The agent's conversations run to many turns, and each request currently re-uploads the entire history for the API to validate and tokenize again. Message threads (Claude Messages API, beta) keep the conversation on the server for a short time, so most of that work applies just to the newest turn. We expect smaller requests and a time to first token that stays lower and steadier late in a run. Long agent loops are where the feature helps most.

*What changed.*

```python
client = anthropic.Anthropic()

thread = client.beta.messages.thread(
    model="claude-opus-5-6",
    max_tokens=1024,
    system="You answer questions about warehouse stock.",
)

thread.send({"role": "user", "content": "We are counting aisle 7 today."})
reply = thread.send({"role": "user", "content": "What should we count first?"})

for block in reply.content:
    if block.type == "text":
        print(block.text)
```

Constructing the helper takes ordinary Messages request fields and makes no network request. The first `send` creates the thread, and each later `send` continues it. The helper builds the requests, attaches the `message-threads-2026-08-12` header, remembers the full conversation and replays it when the API can't continue the thread.

*What stays.* Our transcript table. The helper's copy exists in memory for as long as the helper object does and is saved nowhere else, while a stock count can span a redeploy. The server copy is no substitute. No create or continue response reports whether the API stored that turn, and the answer arrives only with the next continue request. The application therefore remains the source of truth and keeps writing every message to the table.